**Q: On a Title VII disparate treatment chart, I'd keep pretext evidence apart from the prima facie evidence. Does Anthropic's claim-chart template agree?**

It does. The Title VII disparate treatment template for the claim-chart skill, in Anthropic's claude-for-legal repository, says: "The chart should separate prima facie evidence from pretext evidence." The template follows *McDonnell Douglas* burden-shifting, which moves in stages. The plaintiff first makes the prima facie case, the four-element initial showing. The burden then shifts to the defendant to articulate a legitimate nondiscriminatory reason. After that it returns to the plaintiff, who must show pretext. Prima facie evidence goes to the first stage and pretext evidence to the last. The template is a baseline, so the jurisdiction's pattern jury instruction or governing statute still needs to be confirmed before mapping.